A warehouse operations agent worked well on Claude Opus 5. It skipped reasoning for quick stock lookups, always forced a call to its inventory function, reused reasoning between chats, and operated a legacy desktop program. After a switch to Claude Opus 5.5, requests began to fail.

Each habit meets one of the four breaking changes in Claude Opus 5.5:

1. Thinking can't be disabled. Effort is the only control, and it defaults to `medium`, so quick lookups are tuned by setting effort.
2. A forced `tool_choice`, which compels the model to call a tool, returns a 400. The agent has to stop forcing the inventory call.
3. Thinking blocks are tied to the model and the conversation, so they can't be moved freely between chats or models.
4. Computer use, which drives the desktop program, needs the `computer_toolset_20260801` toolset.